**Worked example: one agent, from scaffold to production, with AWS Agents**

Suppose a developer plans to build an AI agent on AWS and installs AWS Agents, a plugin from the Claude plugin marketplace. The sequence below is one possible path through the skills that the plugin's listing describes; the ordering is illustrative.

1. **Scaffold.** She starts with the skills for scaffolding, which set up the agent's initial structure with Amazon Bedrock AgentCore. The listing names Strands and LangGraph for this step, and she picks LangGraph. Strands would have been the other choice.

2. **Add memory and policies.** Her agent needs to retain information, so she uses the memory skills. For policies, the plugin's skills work with Cedar, so Cedar policies are what she writes.

3. **Evaluate.** Before release she turns to the evaluation skills to assess how well the agent performs.

4. **Harden.** The plugin's production hardening skills address four topics. Inbound auth concerns authenticating whoever calls the agent. IAM, AWS's Identity and Access Management, concerns permissions. Rate limiting caps the volume of requests, and cold-start tuning deals with startup delay. She works through all four.

5. **Observe and debug.** Once the agent is running, the observability skills help her see what it is doing. When a request fails, she uses the skills for debugging traces and logs to investigate.

Each step draws on an area named in the AWS Agents listing, whose short summary reads: "Skills for scaffolding agents with Amazon Bedrock AgentCore, connecting tools, memory, policies, evaluation, debugging, and production hardening."